Before a self-hosted Claude Managed Agents server can call models through a model gateway, it needs a destination, a request shape, and a translation of model IDs. The destination is `inference.gateway.url`. The shape is `inference.gateway.format`, which is `bedrock-invoke`, `anthropic-messages`, or `vertex-raw-predict`, depending on what the gateway accepts. The translation is `inference.gateway.model_map`, with an entry for each model ID available to agents and the gateway's ID for that model. You supply all three values, because the server has no defaults for them. With a provider other than `gateway` in `inference.provider`, these settings don't apply.